One less login to manage is the benefit Anthropic describes for people who use Claude. Whether they are creating an account for a new app or connecting a plugin that links Claude to an app or tool, they can use their Claude account for that step. The feature that provides this is Sign in with Claude, released in beta on December 16, 2026.